The section headings of every launch memo produced by `/launch-review`, a skill in Anthropic's product-legal plugin, come from the review categories that product counsel names during setup, for example contractual, privacy, IP or regulatory. The same round of questions records whether counsel's review is advisory or a formal sign-off, and what form it takes: Slack thread, ticket comment or memo. Claude collects these answers under the framework questions in Part 2 of the `cold-start-interview` skill in the claude-for-legal repository.